**File path variables in the Agent Proxy unit**

Four `SELF_HOSTED_AGENT_PROXY_*_FILE` environment variables tell Claude Code's self-hosted Agent Proxy (public beta) where its files are. In the systemd unit for a Linux VM, `KEY_FILE` names the Agent Proxy key issued on claude.ai, `CA_FILE` names the interception certificate authority's file, and `TLS_CERT_FILE` and `TLS_KEY_FILE` name the listener's certificate and private key. Edit the paths if your files are stored elsewhere.

```ini
Environment=SELF_HOSTED_AGENT_PROXY_KEY_FILE=/etc/agent-proxy/agent-proxy-key
Environment=SELF_HOSTED_AGENT_PROXY_CA_FILE=/etc/agent-proxy/interception-ca.pem
Environment=SELF_HOSTED_AGENT_PROXY_TLS_CERT_FILE=/etc/agent-proxy/tls.crt
Environment=SELF_HOSTED_AGENT_PROXY_TLS_KEY_FILE=/etc/agent-proxy/tls.key
```